# Decision guide: a technical dispute in an MCP group

Contributors to the Model Context Protocol (MCP) project meet in working groups, each with a WG Lead, and interest groups, each with an IG Facilitator. These questions route a technical disagreement.

**1. Does it need escalating at all?** The project settles matters at the lowest level that owns them and keeps a written record. WG Leads, IG Facilitators and Maintainers make the day-to-day calls within their scope. Escalate only if you are blocked, if the outcome affects the whole project, or if a documented process demands it.

**2. Where did the disagreement arise?**

- In a working group, go to the WG Lead.
- In an interest group, go to the IG Facilitator.
- In a pull request, go to the Maintainer in scope.

All three paths have a Core Maintainer as second escalation and a response time of 5 business days.

**3. Is it a dispute that skips the first step?** The rules for working groups and interest groups list certain disputes that go straight to Core Maintainers, so check them before approaching the WG Lead or IG Facilitator.

**4. Who may resolve it?** A Core Maintainer designated to resolve a group dispute must share no organizational affiliation with the parties. A Core Maintainer from the same organization as either side cannot take it.

**5. What do you bring?** Write down the decision at stake, the options that were considered and the points on which people disagree. Present this with a clear ask. Expect one of three replies: binding guidance, a request for more information, or escalation to the next level.